**How to Connect Function Health to Claude and Ask Your First Questions**

The Function Health connector links your Function lab-testing membership to Claude so that you can ask about your results in a chat. These steps are for individual Claude users.

**Check that you qualify.** You need to be a Function member with Function login credentials. The connector is available to Claude Pro, Max, and Ultra users in the United States.

**Connect your account.**

1. Open Claude.ai or the Claude Desktop App. The Claude Mobile app cannot complete the initial connector setup, so start from one of the other two.
2. Go to Settings > Connectors.
3. Find "Function Health".
4. Click "Connect".
5. Follow the instructions to log in with your Function credentials.

Enabling the integration is your decision. Claude connects to Function only when you explicitly choose to turn it on. If you want to know how Anthropic collects, uses, and protects this information before you click "Connect", read Anthropic's Consumer Health Data Privacy Policy, which describes exactly that.

**Begin with the broad view.** A health summary is a natural first request:

> Summarize my overall Function lab results

When you want help deciding where to focus, follow it with a narrower question:

> Which health categories are most out of range in my labs?

The first prompt gives you the overall picture of your results, and the second directs your attention to particular categories.